# Troubleshooting: blank fields on Claude Code agent activities in the Compliance API

Some fields returned by `GET /v1/compliance/activities` are empty or unset by design. The entries below cover activities for Claude Code agents and for the agent proxy, which injects credentials into sessions' outbound requests.

**`service_account` is empty on `ccr_agent_proxy_anthropic_oidc_token_exchanged`.**
This activity records the proxy trading an identity token for cloud credentials. The field names the Google Cloud service account the federated token was exchanged into, so it applies to the "gcp" target only. It stays empty for other targets, and also for "gcp" when the federated token was used directly.

**`credentials_expire_at` is unset on the same activity.**
Normally this date-time marks the expiry of the exchanged credentials. With no lifetime returned by the cloud provider, it is left unset. Those credentials served the single request that triggered the exchange and were not cached.

**`token_jti` is missing on `ccr_agent_proxy_anthropic_oidc_token_minted`.**
The field holds the issued token's `jti` claim, for matching against the token a gateway or cloud provider received. Three conditions must all hold for it to be set: `issuance_path` is `proxy_record` or `direct`, the token was for a live session, and the identifier could be read. Substituting `mint_jti` does not work, because it is a different value.

**`cascaded_from_agent_id` is unset on `ccr_agent_deleted`.**
The agent was deleted directly. When the field is set, it names the Slack workspace's dedicated agent whose deletion attempt caused this deletion.

**The agent named in `cascaded_from_agent_id` may not have been deleted.**
The parent's own deletion can fail after the cascade has committed. To confirm it, look for a separate event whose `agent_id` equals the `cascaded_from_agent_id` value.